**Claude's reply starts with `<summary>`, and `</summary>` is my stop sequence. Python one-liner to extract the body?**

The Claude Cookbook summarization guide uses the last line below, which drops everything up to and including the opening tag. The stop sequence has already trimmed the closing tag.

```python
def get_text(response):
    text_blocks = [block.text for block in response.content if block.type == "text"]
    if not text_blocks:
        raise ValueError(f"No text block in response (stop_reason={response.stop_reason})")
    return "".join(text_blocks)

summary = get_text(response).split("<summary>", 1)[-1].strip()
```

`get_text` is a helper that concatenates the text blocks of the Anthropic Python SDK response. It avoids indexing `content[0]`, because the response may begin with a thinking block. If no text block exists and `stop_reason` is `max_tokens`, raise `max_tokens`.